**Estimating how long an archive run takes**

A construction-scheduling company on Claude Models on Google Cloud (Anthropic managed) has 100 flagged messages to save before they expire. The developer wants to pace the script so that it finishes without errors.

The script reads messages listed in Safety Cases, Anthropic's notices about flagged messages, through the Safety Cases API (beta, part of the Compliance API). On this platform and on Claude Platform on AWS, an organization can send 40 message reads per minute, and reads over the limit return a 429 error. One read every 1.5 seconds matches that rate, so 100 messages take about two and a half minutes if nothing else in the organization is reading. The script must also leave out the `anthropic-user-profile-id` header, because on both platforms any message read that sends it fails.